A bootstrap test is the significance check in the Claude Cookbook's latency optimization guide for the Claude API: a latency change is called significant only when the test puts it at p < 0.05. The check exists because latency is noisy. In the guide's baseline of Claude Opus 5.5 at medium effort (published November 2, 2026), the 90th-percentile time to last token, or p90 TTLT, was 10.6s, 11.2s, and 12.2s in three rounds, a spread of 1.6 seconds.